A freelance illustrator pays for an individual Claude subscription and works with clients through a shared chat workspace. She read that letting Claude search those messages was offered to Team and Enterprise customers and wondered whether her own plan was included. The Slack connector, which connects Slack to the Claude apps so Claude can search and reference relevant Slack messages, launched on October 1, 2025 for Claude Team and Enterprise plan customers who had installed Claude in the Slack app. On January 26, 2026, Anthropic posted an update saying that the Slack connector was now available for Claude Pro and Max subscribers. An editor's note on Anthropic's Claude and Slack post adds that its mentions of Max from before October 30, 2026 include what are now the Max and Ultra plans, so the January update covers Pro, Max and Ultra.